**Am I right that a Claude skill only strictly needs two fields in the header of its SKILL.md file?**

You are. The header is called YAML frontmatter, and Anthropic's Complete Guide to Building Skills for Claude lists two required fields for it, placed between --- delimiters. The name field holds the skill's name in kebab-case. The description field states what the skill does and when to use it, and it should include specific trigger phrases. The guide's minimal template looks like this:

```yaml
---
name: skill-name-in-kebab-case
description: What it does and when to use it. Include specific trigger phrases.
---
```

Other fields, namely license, allowed-tools and metadata, are optional.